AWS has the most options for prompting Claude models directly, with three offerings named Claude Platform on AWS, Amazon Bedrock and Amazon Bedrock (bedrock-runtime). Google Cloud follows with a pair, since Claude Models on Google Cloud exists as both Anthropic managed and Google managed. Adding Microsoft Foundry and the Claude API, one entry each, brings the total to seven. Those seven are the platforms that support the Messages API.